To keep a text document at a path inside a memory store under Terraform's control, Anthropic's provider offers a dedicated resource type. Such a document is called a memory, and the resource that declares it is `anthropic_beta_memory`. The provider is published from anthropics/terraform-provider-anthropic on GitHub as public beta, pre-release software, so configurations that use this resource may need changes if a later release breaks compatibility.